**Q: I'm adding a "Need help?" button that starts a Zoom co-browsing session on our long application form. I figured one button at the very bottom, next to Submit, is what's recommended. Is that right?**

A: No, the recommended spots are different. The Form Completion Assistant use case in the partner-built Zoom plugin, which covers agents guiding customers through forms with the Zoom Cobrowse SDK, has a best practice called "Clear Help Triggers". It names three placements for help buttons: at the top of the form, where the button is always visible; at the beginning of each complex section; and near field labels that are confusing. Its own quick-start loan application puts a button reading "Need Help Completing This Form?" in the form header, directly after the page title.